An online board-game store wants an internal inbox screen for flagged conversations from its rules-explainer bot, with no reply button yet. The developer needs to know which calls fill the screen.

On Claude Models on Google Cloud (Anthropic managed), the Safety Cases API has four read routes:

| Route | IAM permission |
| --- | --- |
| `GET /v1/compliance/review/cases` | `complianceReviewCases.list` |
| `GET /v1/compliance/review/cases/{id}` | `complianceReviewCases.get` |
| `GET /v1/compliance/review/notices` | `complianceReviewNotices.list` |
| `GET /v1/compliance/review/items/{id}` | `complianceReviewItems.get` |

These permissions authorize the API for every workspace in the organization, so their reach goes beyond the bot's own workspace. Only `roles/claude.admin` includes them among the predefined roles; the read-only `roles/claude.viewer` does not. Google Cloud records these four routes in Data Access logs, which are off by default and must be turned on before the inbox's reads are recorded.